If a Claude API request to `claude-fable-5-2` or `claude-mythos-5-2` fails, one possible cause is that the sending organization or workspace lacks 30-day data retention. That retention period is mandatory for these models, and it is not new, since Claude Fable 5.1 and Claude Mythos 5.1 demand it too. Claude Fable 5.2 and Claude Mythos 5.2 are designated Covered Models.